An operations coordinator at a surveying company loses time hunting for figures across chat threads and accounting software. He wants to know whether someone in a similar job found a way to stop that.

Kati Jo Hodges, Director of Operations at Premier Geotech and Testing in Baton Rouge, Louisiana, described her answer during the first leg of Anthropic's Claude SMB Tour. She said the integrations are what make Claude most beneficial to her company. Staff talk to Claude through Slack, and it integrates with Intuit QuickBooks. As she put it, "It's pulling everything from everywhere instead of us having to find different pieces of information all over. It's all in one place." Slack and Intuit QuickBooks are both among the partner connectors of Claude for Small Business.